**`mcp_server_*` versus `mcp_directory_server_*`**

`mcp_server_created`, `mcp_server_updated` and `mcp_server_deleted` are Claude Compliance API activity types for MCP (Model Context Protocol) servers added to, reconfigured in or removed from an organization. `mcp_tool_policy_updated` records an MCP tool's permission restriction being set or cleared. The similarly named `mcp_directory_server_*` types concern something else, the organization's own MCP directory listing: `mcp_directory_server_created` for a draft, `mcp_directory_server_updated` for a change, `mcp_directory_server_published` for publishing the approved listing, and `mcp_directory_server_deleted` for deleting it. All appear in `GET /v1/compliance/activities`.